**Q: We serve Claude through a cloud platform and have lots of customers. Do I pull Anthropic's ZDR eligibility list from the cloud side every time I check one of them?**

Neither part of that plan is right. The zero data retention (ZDR) eligibility list, which you match your end customers against, should be downloaded one time for each version Anthropic publishes. One copy serves all your end customers, so per-customer downloads are unnecessary.

The requests that fetch the list, which need the `platform-efs-attestation-2026-11-05` beta, work on the Claude API only. Even if your traffic runs on a cloud platform, send them from your organization on the Claude API.

When the API isn't an option for you, your Anthropic account team can send the list as a file. Request the version's ID (it starts with `elst_`) along with it.